**Traffic still flows after a failed switch, so what is the risk?**

The risk is a restart. Picture a Docker Compose host running a Claude Enterprise MCP tunnel, where you stored a replacement connect token and the second tunnel client never authenticated. Nothing has gone offline, since the client that was already running continues to serve. Should that older client restart, though, it loads whatever token is stored at that moment. The first step of the switch already swapped the old token for the new one, and the file holding it is `data/connect-token` in the deployment directory.